**Q: Is turning thinking off allowed on Claude Haiku 5.5? It works in some of my calls and 400s in others.**

It is allowed, under two conditions that probably explain the inconsistency. The first is effort level: Claude Haiku 5.5 accepts

```json
"thinking": {"type": "disabled"}
```

when `effort` is `high` or lower, and returns a 400 when `effort` is `xhigh` or `max`.

The second is per-message effort changes, meaning a switch of effort partway through a conversation. With thinking off, Claude Haiku 5.5 answers such a change with a 400. Check your failing Claude API calls for either pattern. To keep thinking disabled, hold effort at `high` or below and don't change it per message.